An integration analyst, Farah, is evaluating a vendor's Model Context Protocol (MCP) server. The vendor sent her a link to a Server Card that the server publishes, and she has started copying the endpoint address and headers out of it by hand.

The MCP Inspector CLI can read them for her. For a server that publishes a Server Card, `--server-card <url>` fills in the URL and headers, so she only adds the request:

```bash
mcp-inspector --cli --server-card <url> --method tools/list
```

If her question is about the card rather than the server, a separate method answers it. `--method server-card/check` takes a card URL, an AI Catalog URL or a domain as the target and checks how the Server Card is hosted. That check runs without connecting to the MCP server.